The model identifier in a Claude Desktop usage report appears exactly as the provider or configuration identifies the model, for example `claude-sonnet-5`. In a third-party (Desktop 3P) deployment on Amazon Bedrock, it can be an inference profile ARN, which includes the AWS region and account ID. Claude Desktop 1.52386.0 and later mask the account ID before sending. On Google Cloud, the identifier can be a resource path that includes the project ID.